This `env` block in Claude Code's managed settings changes the proxy address for Claude Desktop local sessions, on Claude Desktop v1.44121.0 or later, and lets requests to `git.example.com` bypass the proxy:

```json
{
  "env": {
    "HTTPS_PROXY": "http://proxy.example.com:8080",
    "HTTP_PROXY": "http://proxy.example.com:8080",
    "NO_PROXY": "localhost,127.0.0.1,::1,.local,git.example.com"
  }
}
```

Both proxy variables point to the same address, and `NO_PROXY` lists four local entries followed by the Git host.